`delete` needs only a `path`, and it works on files and on directories. In the Claude API memory tool, which your application executes on Claude's behalf, a directory target is removed recursively with everything inside it.

```json
{
  "command": "delete",
  "path": "/memories/old_file.txt"
}
```

The recommended results are `Successfully deleted {path}` on success and `Error: The path {path} does not exist` when there is no such file or directory. One target is off limits: reject a `delete` aimed at `/memories` itself, because the tool description tells Claude that it cannot delete that root directory.